The value of `tunnel.connectTokenSecret` is a Kubernetes Secret name: a Helm install of a Claude Enterprise MCP tunnel reads its connect token, the tunnel client's credential, from that Secret. If you create the Secret yourself and have stored a replacement token in a new one, make the move in this order:

1. Record the name currently in your values.
2. Set the new name.
3. Apply the change.
4. Wait until no old pod is left and each new pod is Ready, meaning connected to Anthropic.